A voice app on the Claude API with a large shared prefix and a startup step meets three tests at once: users feel the first request's delay, writing that prefix cold is noticeably slow, and there is time before traffic to act. Worker boot, a finished deploy or the opening of a scheduled window would offer the same opportunity, whereas a background job fails the first test. All three must hold to justify an early cache-write charge for a faster first token, the trade made by prompt cache pre-warming with `max_tokens: 0`.